The List Plugin Shares response in the Claude Plugins API (`GET /v1/organizations/plugins/{plugin_id}/shares`, Claude Enterprise only) has two fields: `data`, an array of PluginShare objects, and `next_page`, the pagination token. Each PluginShare holds `type` (always `plugin_share`), `granted_at` (a date-time), `plugin_id`, and `target`, which says who the Plugin is shared with.

```json
{
  "data": [
    {
      "granted_at": "2026-03-14T09:26:53.589793Z",
      "plugin_id": "plugin_01JyHfbRkZvD1gW7oTqXc3Ne",
      "target": {
        "type": "organization"
      },
      "type": "plugin_share"
    }
  ],
  "next_page": "page_MjAyNi0wOS0xNlQxNDowNTowOVo"
}
```